A late arrival on the Compliance API Activity Feed can mean that a fault stopped the feed from getting an Access Transparency event's position in the beta transparency log. The feed waits instead of publishing the event incomplete, and nothing disappears, because appending to the log happens first. After remediation the event appears together with its position. For that reason, an event from an enrolled period after the log's creation is not expected to lack `transparency_log_leaf_index`.